Rafael, a release engineer, wants Anthropic to trust the identity tokens that GitHub Actions issues, and he prefers a single terminal command to writing a program. The Claude API's Create Federation Issuer endpoint registers an OpenID Connect (OIDC) issuer for workload identity federation, and curl is enough:

```bash
curl https://api.anthropic.com/v1/organizations/federation_issuers \
    -H 'Content-Type: application/json' \
    -H 'anthropic-version: 2026-10-21' \
    -H "Authorization: Bearer $ANTHROPIC_API_KEY" \
    -d '{
          "issuer_url": "https://token.actions.githubusercontent.com",
          "name": "github-actions"
        }'
```

The variable name can mislead. It reads `ANTHROPIC_API_KEY`, yet the bearer value must be an OAuth access token with the `org:admin` scope. Admin API keys are not accepted on this endpoint. Rafael can get a suitable token from `ant auth login --scope org:admin` or from a workload identity federation rule, and he places that token in the variable before running the command.